Turbine inspection notes at a wind farm are summarized by Claude in two places. The technicians' sandbox should pick up every prompt improvement immediately, and the monthly report should be produced by one exact, known configuration.

One agent in Managed Agents (beta, Claude Platform) can serve both, because the `agent` field of `POST /v1/sessions` accepts two forms. An agent is a saved, versioned configuration, and a session is one run of it. As Python values:

```python
# String shorthand: resolves to the latest version
agent = "agent_abc123"

# Object form: names the version explicitly
agent = {"type": "agent", "id": agent_id, "version": agent_version}
```

Sandbox sessions use the string. Report sessions use the object, filled with the `agent.id` and `agent.version` that were stored earlier. Either way, the session pins its version at creation time and keeps it while it runs.